**Answering too soon can cost you scripts at the cap**

An approval is pending, the session has just hit its spending limit, and replying looks harmless. In Claude Managed Agents with async tools, a result for any open call on the thread closes the window for saving two groups: scripts that call again after a first budget error, and scripts paused over a lot of unread output. The server ends both. Threads running only MCP Tasks have those tasks canceled and their scripts ended. To keep the two groups, hold your answer until you have raised or removed the `budget`.